Graham is the IT administrator who manages his company's GitHub installation in the Claude Tag admin settings. He shares his screen while training a new colleague and worries that one stray click could connect everything, or cut the connection, for the whole organization.

Claude Tag has a safeguard for those two actions. The Claude Code 2.1.269 release (September 11, 2026) added a confirmation dialog in Claude Tag admin settings that appears before Connect all or Disconnect on a GitHub installation. Its purpose is to guard against accidental organization-wide changes.

In practice, selecting Connect all or Disconnect brings up the dialog first, and the action waits for confirmation. Graham teaches his colleague to read that dialog each time, because confirming it makes a change that can affect the entire organization.